**The Claude in Chrome toggle in Claude Desktop**

The Claude in Chrome toggle sits in the Connector settings of the Claude Desktop app. If the toggle isn't active there, the fix is to restart or update Claude Desktop. This check is part of troubleshooting a Claude in Chrome extension that won't connect to the desktop app, where the first step is restarting or updating the extension.